**Q: I'm writing the server side of MCP tasks. When a client polls, does the reply look the same every time, or does it depend on how far along the work is?**

It depends on the task's status. Under SEP-2663, the MCP Tasks Extension proposal created 2026-04-27, a server that receives `tasks/get` MUST check the status and return a `Task` object carrying that status:

- `working`: no extra payload.
- `input_required`: adds `inputRequests`, the requests that the client needs to fulfill.
- `completed`: adds a `result` field containing the final result.
- `cancelled`: no extra payload.
- `failed`: adds the error that occurred during execution, in the `error` field.

A tool call that returned a result with `isError: true` counts as `completed`, because `failed` is reserved for JSON-RPC errors. SEP-2663 is a Final historical record, and the current MCP specification is authoritative.